Logging out of Claude for Outlook deletes three things: the user's saved Outlook conversations, their writing style, and what Claude has learned about their writing. Some fixes require a log-out and a new sign-in, such as entering a model ID for an LLM gateway or picking up a new deployment on Foundry direct, where the add-in calls a Microsoft Foundry resource directly. The IT team should tell users about the deletion before asking them to log out.